**Deleted or archived: tearing down Claude Managed Agents with Terraform**

Tearing down a Claude Managed Agents configuration with the Anthropic Terraform provider archives agents and deployments, but other objects are deleted. Deletion is the outcome of `terraform destroy` for environments (`anthropic_beta_environment`), vaults (`anthropic_beta_vault`), vault credentials (`anthropic_beta_vault_credential`) and memory documents (`anthropic_beta_memory`). A skill goes along with every one of its versions when you destroy `anthropic_skill`. Memory stores carry one condition: destroying `anthropic_beta_memory_store` deletes the store only if it isn't archived. A `beta_` in a type name marks a beta API.